Posting in GitHub Discussions or in a Discord thread is how an enterprise practitioner submits a problem statement or use case about running the Model Context Protocol (MCP) in production. The submission happens asynchronously, and the review takes place at a monthly meeting. This is the contribution process of the MCP Enterprise Interest Group.